**Before I let the employment-legal plugin touch my investigation memo, I'd like to know what checks it's told to make. Will it flag gaps? And could it rewrite my draft without telling me what's different?**

The investigation-memo skill in Anthropic's `employment-legal` plugin (the Employment Counsel plugin in the claude-for-legal repository) gives Claude one instruction for each situation.

For a memo being drafted for the first time, Claude is told to warn you if high-priority sources are still open on the checklist. That tells you the first cut is being written while those sources remain outstanding.

When a memo already exists and is being updated, Claude is told to show what changed before rewriting it. The order is part of the instruction: the changes are presented first, and the rewrite of the draft comes after.